**Q: I like how my cloud agent's code sees only a placeholder instead of the real API key. Will I keep that after migrating to our own sandbox?**

You won't, so account for it in the migration plan. That behavior comes from environment variable credentials in Claude Managed Agents (beta). The secret is stored in a vault, code in the sandbox sees a placeholder, and Managed Agents swaps in the real secret only in outgoing HTTPS requests to the hosts the credential allows.

Environment variable credentials are not available with self-hosted sandboxes. If your agent depends on them, weigh that when choosing where its tools run. A cloud environment is the recommended choice unless tools must run on infrastructure you control.